**Some of the forms my Agent Skill handles only make sense when you see the page layout. Is Claude limited to working from extracted text?**

No. If an input can be rendered as an image, the Skill can have Claude analyze it with its vision capabilities, which help with layouts and structures. For a PDF form, put steps like these in the Skill's instructions:

````markdown
## Form layout analysis

1. Convert PDF to images:
   ```bash
   python scripts/pdf_to_images.py form.pdf
   ```

2. Analyze each page image to identify form fields
3. Claude can see field locations and types visually
````

With the page images, Claude can see where each field sits and what type it is. In this example `pdf_to_images.py` is not supplied for you, so as the Skill's author you have to write that script.